**Fallback credit errors that ask for a removal**

Two errors in Claude's fallback credit beta (`fallback-credit-2026-07-01`) tell the developer to delete something from the retry:

```text
fallback_credit_token: {fields} must be omitted from the retry to redeem the token
```

```text
fallback_credit_token: cannot be combined with `fallbacks`
```

In the first, `{fields}` lists settings from the refused request that the fallback model doesn't accept. Remove them and resend with the same token. The second appears when the retry sets `fallbacks`, and taking that parameter out fixes it.